**Credit and debit cards for Claude purchases**

Credit cards and debit cards are accepted by Anthropic for all Claude purchases. A card of either type can still be declined for other reasons, such as insufficient funds, a billing address that differs from the bank's records, or an unsupported billing location. Third-party payment processors such as PayPal and Venmo are not accepted, so a credit or debit card is the alternative to use in their place.